**Mapping versus rewriting in anthropic-sdk-ruby**

Placing `model` in the URL, or carrying `anthropic_version` and `anthropic_beta` in the request body, might look like the request rewriting that the CLAUDE.md contributor guide of anthropics/anthropic-sdk-ruby prohibits. The guide says otherwise: these moves are protocol translation, which counts as mapping. The ban on validating, hoisting, merging, reordering or dropping parts of a caller's request leaves them untouched. In the Ruby SDK this translation is done in the method `adapt_request`.